**Why a WebSocket to an allowed host gets refused**

A driver checks a handshake to `wss://example.com/feed` and gets a refusal, although `example.com` is on the allowlist. The cause is the scheme: Anthropic's example URL policy for the browser toolset (beta, Python and TypeScript SDKs) permits only `http` and `https` URLs and `about:blank`. Rewrite `wss://` as `https://` and `ws://` as `http://` first, then pass the result to the policy's checking function, `isAllowed()` in TypeScript or `is_allowed()` in Python.

```typescript
// isAllowed: the URL check shared with your urlPolicy
isAllowed("wss://example.com/feed");   // false: scheme refused
isAllowed("https://example.com/feed"); // true when example.com is listed
```